The finance integration at a property management firm keeps a config file with one line per Claude feature it depends on, including any beta identifier. A developer is adding a nightly job that totals Claude spending per building, covering projects along with loose chats and coding sessions, and the line for this feature is still blank.

The value to record is the beta header for Usage and Cost Analytics API reports that include chat and session tags:

```
analytics-usage-cost-2026-08-24
```

Chat and session tags label work outside claude.ai projects, meaning chats, Claude Code sessions and Cowork sessions, so that a report can count it alongside project usage. The feature's status is beta, and the reports are open to eligible Claude Enterprise organizations. The job also needs an Analytics API key, which the Python example for this report reads from `ANTHROPIC_API_KEY`.